A vehicle moving with no spotter, an excavator working too near a boundary and a worker standing in a blind spot are examples of detection events, raised by computer vision models running on the heavy machinery itself. Each one is sent to the cloud, processed by a vision-language model, and kept together with government regulations, company safety policies and machine telemetry. This is the architecture of Presien, as Anthropic's case study describes it.